**The chdb-datastore skill**

`chdb-datastore` is one of the skills in the ClickHouse Best Practices plugin for Claude. Its description says to use it when a user has tabular data and wants to filter, group, aggregate or join it, or to speed up slow pandas. The forms of tabular data it names are pandas DataFrame, parquet, csv, Arrow and json. The skill provides chDB DataStore, which it describes as having the same API as pandas.